A freelance web developer named Tomás pays for the Pro plan. He watched a colleague set off a crowd of background agents from Claude Code, and he wonders whether he needs a different plan to do the same.

He doesn't. The feature is Claude Code's dynamic workflows: JavaScript scripts, written by Claude, that orchestrate many subagents at once. They are available on all paid plans, Pro included, but Pro users have to turn them on. Tomás opens the settings in his session:

```text
/config
```

There he finds the Dynamic workflows row and turns the feature on.

A paid plan is not the only way in. Dynamic workflows are also available with Anthropic API access, and on Amazon Bedrock, Google Cloud's Agent Platform and Microsoft Foundry, so a client of his who runs Claude Code through one of those platforms can use them too.